Claude Managed Agents skills (beta), the filesystem-based resources that give an agent domain expertise, are supported on 20 models, grouped here by family:

- Fable: `claude-fable-5-2`, `claude-fable-5-1`, `claude-fable-5`
- Mythos: `claude-mythos-5-2`, `claude-mythos-5-1`, `claude-mythos-5`, `claude-mythos-preview`
- Opus: `claude-opus-5-6`, `claude-opus-5-5`, `claude-opus-5`, `claude-opus-4-8`, `claude-opus-4-7`, `claude-opus-4-6`, `claude-opus-4-5-20251101`
- Sonnet: `claude-sonnet-5-6`, `claude-sonnet-5-5`, `claude-sonnet-5`, `claude-sonnet-4-6`
- Haiku: `claude-haiku-5-5`, `claude-haiku-4-5-20251001`